A major-version upgrade guide for an Anthropic SDK is a document kept in that SDK's GitHub repository. It lists the changes involved in upgrading the SDK package itself across a major version, and it is the authoritative list. Its subject is the SDK package, which distinguishes it from the per-model migration guides on platform.claude.com. The Python SDK has such a guide for the move from 0.x to 1.x.